Marisa Okafor runs IT for a chain of dental clinics, and a new branch opens soon. She wants a script that shows the phone locations her Zoom account already has, adds one and later corrects its details.

Zoom Phone calls these records sites. The Zoom Phone API reference (`skills/rest-api/references/phone.md`) in the partner-built Zoom plugin of anthropics/knowledge-work-plugins lists five site-level operations, each with an operation ID, its name in Zoom's OpenAPI document:

```
GET    /phone/sites            listPhoneSites
POST   /phone/sites            createPhoneSite
GET    /phone/sites/{siteId}   getASite
PATCH  /phone/sites/{siteId}   updateSiteDetails
DELETE /phone/sites/{siteId}   deletePhoneSite
```

Listing and creating use the collection path, while reading, updating and deleting need the site's ID in place of `{siteId}`. Marisa lists with `GET`, creates the branch with `POST` and corrects it with `PATCH`. Every path follows the base URL `https://api.zoom.us/v2`.